Switching windows is what slows down a freelance web developer. He writes a few lines for a client's site, opens a browser to check a bug report, goes back to the code, then returns to the browser to see whether an automated job finished. He would like to handle all of it in the place where he writes code.

The GitHub plugin for Claude Code is meant for this. It lets developers manage four kinds of things on GitHub without leaving their development environment: repositories, issues, pull requests and workflows. This works because the plugin links Claude Code directly to GitHub's platform through the official GitHub MCP server. Once his GitHub account is connected, he can stay in Claude Code and type a request such as "Create an issue for the login bug in my-app repo" in place of a trip to the browser.